`client.beta.messages.stream(...)` combines with `BetaFallbackState` in one parenthesized `with` statement when Python code streams through client-side fallback, the Claude SDK's beta refusal-retry middleware. Inside the block, `stream.text_stream` yields text and `stream.get_final_message()` returns the full response, whose `model` field identifies who served it. Checking the stop reason is still required, since a stream doesn't retry every refusal.

```python
from anthropic import Anthropic, BetaFallbackState, BetaRefusalFallbackMiddleware

client = Anthropic(
    middleware=[BetaRefusalFallbackMiddleware([{"model": "claude-opus-4-8"}])],
)
state = BetaFallbackState()

with (
    state,
    client.beta.messages.stream(
        model="claude-opus-5-5",
        max_tokens=1024,
        messages=[{"role": "user", "content": "What is a use-after-free bug?"}],
    ) as stream,
):
    for text in stream.text_stream:
        print(text, end="", flush=True)
    response = stream.get_final_message()
print("\nServed by", response.model)
```